**New to this: how do I see which GitHub repos a Claude Tag Bundle gained or lost?**

Open the Activity Feed event `ccr_agent_proxy_profile_updated` and read `github_access_changes`. It contains one item per GitHub organization whose access changed.

For write access, `repos_added` and `repos_removed` hold the names of repositories that gained or lost it, and `repo_ids_added` and `repo_ids_removed` hold their GitHub IDs. For read-only access, `read_only_repo_ids_added` and `read_only_repo_ids_removed` hold the GitHub IDs of repositories that became read-only or stopped being so.

Check two flags before trusting the lists as complete: `repos_truncated` is `true` when a long list of write access changes was cut, and `read_only_repo_ids_truncated` does the same for read-only changes. The Claude Tag API is a beta feature for Claude Enterprise organizations only.